**Storing or rereading a skill's body**

The body of a skill in Agent Skills is the markdown content after the frontmatter in `SKILL.md`. A client has two options for when to get it. Storing the body at discovery time makes activation faster. Reading it at activation time from `location`, the absolute path to the `SKILL.md` file kept in the skill record, uses less memory in aggregate and picks up changes made to skill files between activations.